Consider a 3D-printing service whose agent repairs uploaded model files, a task that can take many minutes. A short-lived dispatcher empties the job queue, starts a container for every job and finishes. The developer worries that the dispatcher's exit will signal a stop while containers are still busy.

In a self-hosted Claude Managed Agents environment, the work poller's `auto_stop` option governs this. With it on, the poller posts a stop signal after its iterator exits. When the launched container owns the stop call, set it to `False`. That is the case when the container runs `handle_item()`, the SDK worker method that services one claimed item and force-stops it itself.

```python
async for work in client.beta.environments.work.poller(
    environment_id=environment_id,
    environment_key=environment_key,
    drain=True,
    auto_stop=False,
):
    ...
```

TypeScript spells it `autoStop: false`, and Go uses `AutoStop: param.NewOpt(false)`.